Deleting a Claude account also removes the Claude profile that belongs to it. The profile is the page at a link such as claude.ai/u/your-username, where an account holder can share artifacts they've made. Its username is tied to the account it was chosen on and can't be transferred. Claude profiles and usernames are in beta on Ultra plans.